`anthropic.TextBlock` is the variant that holds Claude's written text in a Go SDK response, in its `Text` field. The items of `resp.Content` are not of this type directly. Each is a `ContentBlockUnion`, a flattened struct, and `AsAny()` returns the actual variant so that a type assertion can test for text.

```go
for _, block := range resp.Content {
    if text, ok := block.AsAny().(anthropic.TextBlock); ok {
        fmt.Println(text.Text)
    }
}
```

Blocks of other kinds, such as tool calls, fail the assertion and are skipped.